**Decision guide: which type fits this tool name?**

An application on the TypeScript Agent SDK that logs or inspects tool activity can choose a type from the tool's name.

**Does the name look like `mcp__<server>__<tool>`?** Then it belongs to an MCP (Model Context Protocol) server. A hypothetical server called `weather` with a tool called `forecast` would appear as `mcp__weather__forecast`. The arguments have the type `McpInput`, which is `{ [k: string]: unknown }`. That type restricts neither field names nor values, since every server chooses its own parameters. To learn what `forecast` accepts, read the tool schema of the `weather` server.

**Is the name `Agent` or `Task`?** Both refer to the subagent tool. `Agent` is the current name, and `Task` is the previous one, still accepted as an alias as long as the tool is available to the session. The result type is `AgentOutput`.

**Is it another built-in tool?** Pick the matching output type. Shell commands map to `BashOutput`, user questions to `AskUserQuestionOutput`, and file work to `FileReadOutput`, `FileWriteOutput`, `FileEditOutput` or `NotebookEditOutput`. Searching uses `GlobOutput` and `GrepOutput`, and web access uses `WebFetchOutput` and `WebSearchOutput`.

**Must one function accept output from many tools?** Use `ToolOutputSchemas`, the union exported from `@anthropic-ai/claude-agent-sdk/sdk-tools`. Besides the types above, it includes `ArtifactOutput`, `McpOutput`, `MonitorOutput`, `ProjectsOutput`, `TodoWriteOutput`, `WorkflowOutput`, and the Cron, Task, plan mode, worktree and MCP resource output types.

```typescript
function kind(name: string) {
  if (name.startsWith("mcp__")) return "mcp";
  if (name === "Agent" || name === "Task") return "subagent";
  return "built-in";
}
```